**When resending a structured outputs request stops helping**

Some inputs don't fit a JSON schema: a required value is absent from the input, or the schema has no way to express the case. Resending such a request to the Claude API might keep failing. After a failed retry, first verify that the keys and values your prompt asks for match those in the schema. If there is no discrepancy, route the request to a person or a log rather than discarding it. These steps apply when models later than Claude 5.5 return `schema_enforcement_failed` again.